Claude Models on Google Cloud (Google managed) and Microsoft Foundry (hosted on Azure) both support Claude's web search tool through the Messages API, on all models, with one limit. Only the basic version, `web_search_20250305`, is offered. Dynamic filtering, in which Claude writes and runs code to filter results before they reach the context window, arrived with `web_search_20260209` and is not available on these two platforms.